Before output is finalized, the Claude marketplace plugin Brand Voice offers a way to run four checks: open question coverage, completeness, consistency and compliance. Both brand guidelines and content can be measured against brand standards in this step. Among the plugin's five agents, the one that performs this validation is quality-assurance.